A wrong-workspace mistake can go unnoticed when you offer Enterprise Frontier Safeguards (EFS) on Claude Platform, because the misdirected call isn't guaranteed to fail. It can complete successfully with EFS not applied. The cause lies in how the Messages API routes traffic: each request uses the workspace on which its credential acts. Check the workspace selection separately for CLI sign-ins, federation tokens, multi-workspace credentials and Developer API keys.